**The project `collaborators` path in the Zoom Whiteboard API**

`/whiteboards/projects/{projectId}/collaborators` is the path that the Zoom Whiteboard API uses for a project's collaborators, and its final word is plural. The Zoom plugin's Whiteboard reference lists three methods on it: `GET` returns the project's collaborators, `PATCH` updates them, and `POST` shares the project to new users. A fourth call, with a collaborator ID added to the path, removes a collaborator from the project.

```
GET    /whiteboards/projects/{projectId}/collaborators
PATCH  /whiteboards/projects/{projectId}/collaborators
POST   /whiteboards/projects/{projectId}/collaborators
DELETE /whiteboards/projects/{projectId}/collaborators/{collaboratorId}
```